**First time with Terraform here. The apply for our Claude bucket on Google Cloud failed with an error I can't match to any known fix. What's the fallback?**

Run the apply again, from the same folder and with the same values. That is the default remedy whenever a Terraform apply or the Claude Console's **Test setup** fails during Google Cloud customer-owned storage setup for Enterprise Frontier Safeguards (beta) and the failure has no specific fix of its own.

One timing detail matters if your project is new: when Google Cloud refuses a grant or the bucket there, wait 10 minutes before the second apply. Some failures do have their own handling. A plan saying a grant "is tainted, so must be replaced," for example, must not be applied.